To get the bugs in an RPG Maker project found, along with an explanation of how each can be fixed in the editor, a Claude user can turn to a command from oasis-b's RPG Maker Helper plugin. The plugin covers RPG Maker MV and MZ and is read only. The command for this job is `/bug-hunt`.